A `cache_control` breakpoint in Claude prompt caching misses the cache when it sits 20 or more blocks past the last write. Take a conversation whose latest entry is at block 15 and whose next request has 35 blocks, with the breakpoint on block 35. The system checks 20 positions, blocks 35 through 16, and finds nothing, since block 15 lies one position outside the lookback window. A second breakpoint at block 15 opens another window there, and that one finds the entry.